Priya maintains a large TypeScript service. Each time her AI coding assistant changes a file, she switches to a terminal, runs the build, copies the type errors, and pastes them back into the chat. The round trip eats her afternoon.

Claude Code's LSP tool removes that loop. The tool gives Claude code intelligence from a language server, a program that keeps running and analyzes source code. After every file edit, it automatically reports type errors and warnings, and Claude can fix them without a separate build step.

Priya has setup to do first. The LSP tool stays inactive until she installs a code intelligence plugin for her language, and she installs the language server binary herself. It also stays inactive in cloud sessions, where Claude Code doesn't start plugin language servers.